A contributor looking on GitHub for the Events extension of the Model Context Protocol (MCP) should open `modelcontextprotocol/ext-events`. The Tasks extension, which provides durable asynchronous execution, has its home in `modelcontextprotocol/ext-tasks`. For incubation, the repository is `modelcontextprotocol/experimental-ext-triggers-events`. All three are resources of the MCP Tasks and Events Working Group.